**Q: Writing onboarding notes for colleagues who have never touched the Claude API. After they create an account, what are their options for actually getting going?**

Start the notes with a warning that a fresh Claude API account includes no free credits. Then list the three routes:

1. **Purchase credits.** Use the Billing page of the Claude Console (`platform.claude.com/spending/billing`), where purchases start at $5 USD.
2. **Claim plan credits.** Anyone on a Claude Max, Ultra, or Team plan can claim the API credits that the plan includes each month.
3. **Ask about a trial.** This route is for evaluating the API for enterprise use, and it goes through Anthropic sales at claude.com/contact-sales.

Each colleague needs only one of the three to begin.